**Q: We replaced our Claude for Government Web shared project with a skill. I assumed its instructions would now be active in every chat in Claude Desktop. Is that wrong?**

Yes, a skill isn't always on. In Claude Desktop connected to Claude for Government, a skill applies only when a task matches it or when you select it. A conversation about something unrelated won't pick up its instructions unless you select the skill.

If your team needs those instructions in every conversation, there is another route: each person can keep a copy of the project instead. Claude Desktop has no shared projects here, so these are individual copies. The docs page Replace shared projects shows how to set that up.